**Q: First time using Cowork in Claude Desktop. I sent my request to process a batch of vendors, and Claude started asking me questions instead of just doing it. Did I write a bad prompt?**

Probably not, since this is expected behavior in Cowork. After your initial prompt, Claude may ask how you want the batch handled, and then build a plan that you can review in the sidebar. Putting the questions and planning at the start has a purpose: it helps Claude run the task from end to end with fewer interruptions later on. Answer what it asks, then read through the plan in the sidebar to confirm that it matches the outcome you had in mind.